"We only wanted data retention switched off, and I can't find a form for that," writes a client of a shift-scheduling assistant after opening its enrollment link. Anthropic had told the vendor that its customers apply directly for zero data retention (ZDR).

The form to use is the Enterprise Frontier Safeguards application, under **Programs** in the Verification Portal. End customers fill it in even if they need only ZDR.

The same program appears on the vendor's side of Claude Platform. Anthropic must approve the vendor's company for Enterprise Frontier Safeguards, and a company that isn't approved has to apply. The vendor doesn't have to set it up, and its admin can accept the Platform Zero Data Retention terms before the approval arrives.